**Jamf and Claude Enterprise**

Jamf is a large North American software company that manages and secures Apple devices for more than 70,000 customers worldwide. When it set out to bring AI to its entire workforce, it chose Claude Enterprise and procured it through AWS Marketplace. Anthropic's case study on the rollout reports that active usage among Jamf's licensed employees reached 89% within eight weeks of the company-wide launch.